Each time a data-journalism team's agent runs an install command, another download server turns out to be blocked, and someone adds it to the allowlist by hand.

Claude Managed Agents (beta) offers a single switch. In a cloud environment with `limited` networking, `allow_package_managers` opens a set of public package registries and code hosts in addition to the entries in `allowed_hosts`. It starts as `false`. With the Python SDK:

```python
environment = client.beta.environments.create(
    name="newsroom-data",
    config={
        "type": "cloud",
        "networking": {"type": "limited", "allow_package_managers": True},
    },
)
```

Java and PHP call it `allowPackageManagers`; C# and Go call it `AllowPackageManagers`. The set of hosts is maintained by Anthropic and can change. There is also a risk to weigh: when the agent handles untrusted input, such as scraped pages, a successful prompt injection could copy sandbox files out through one of those hosts.